**Adding a chatty panel next to the product grid**

An outdoor gear retailer has a Claude-powered helper. Shoppers write "a light tent for two people" and see matching listings from the store's catalog. Now a designer proposes a side panel that shows Claude's unrestricted replies beside those listings.

That panel would change the product's classification on Claude Platform, which labels offerings promptable or non-promptable by what end customers can do. A retail shopping assistant that returns matching listings from the developer's catalog is non-promptable because its output is limited, even though shoppers describe what they want in their own words. A shopping assistant that returns Claude's unrestricted replies alongside catalog listings is promptable. The team can keep the helper non-promptable by returning only listings. If they ship the panel, they should reclassify the helper as promptable.